Felix writes custom skills and agents for his web project in Claude Code, but he has never packaged them as a plugin. He assumes that no checker exists for loose files like these.

`claude plugin validate` handles them. When the directory you name has neither `.claude-plugin/marketplace.json` nor `.claude-plugin/plugin.json`, Claude Code validates component files, and the directory's name decides which ones:

* A directory named `skills`, `agents`, or `commands`: the files inside it
* A directory named `.claude`: the `skills`, `agents`, and `commands` directories inside it
* Any other directory: those three directories under its `.claude`

Felix can check only his agents, or all three kinds from the project root:

```bash
claude plugin validate .claude/agents
claude plugin validate .
```